A product counsel named Tomasz is screening a proposal from the HR team for a new AI tool. During screening, the proposal trips a flag showing that a regulation applies to this kind of use. He wants to know whether that means auditing the company against the whole law.

In the ai-governance-legal plugin of Anthropic's claude-for-legal repository, that screening step is use case triage, and it connects to the reg-gap-analysis skill. When a newly triaged use case hits a regulatory trigger, the gap analysis runs on the specific requirement for that type of use case. The scope is therefore the requirement tied to the use case Tomasz just triaged.

A gap analysis compares what a regulation requires with what the company does now, and marks each requirement's gap as None, Partial or Full. Tomasz reviews the result as a draft before deciding anything.